**Do I need separate cleanup logic for a token retry and for server-side fallback?**

*We use Resumable Messages on the Claude API. Some refusals we retry on another model with the resumption token, and other requests use server-side fallback. Two handlers?*

One set of fallback block rules covers both. With Resumable Messages (beta, header `resumption-2026-10-08`), a `fallback` block appears when another model takes over a refused turn, and the rules apply after either a token retry or a server-side fallback. Send every complete block back as received, and keep the beta header on later requests. Remove text that the new model restarts from your display only, leaving `messages` intact. Don't run a tool call that has no result and precedes the `fallback` block in the same `assistant` message.